Most of the notices that Declan posts for his game studio are low priority, such as a new lunch-and-learn. This week is different: the build servers move on Friday, and he wants the note in front of artists and programmers however they have Claude Desktop on 3P (third-party mode) laid out.

The `placement` attribute of `organizationAnnouncement` (since version 5.1231.0), the key that shows everyone one closable message, controls where it appears. With `inline`, the default when the attribute is unset, the message is a card on the start screens of Claude and Code. With `modal`, it is a dialog over the whole window. Those are the only two values.

For the server move, Declan chooses the dialog:

```json
{
  "organizationAnnouncement": {
    "title": "Build servers move on Friday",
    "body": "Push your work by Thursday evening.",
    "placement": "modal"
  }
}
```